**Q: Why does Claude Code suddenly ask permission just to run `git status`?**

Probably because you trust only a folder inside the repository. In that situation, Claude Code 2.1.349 made Claude's `git status`, `diff` and `log` ask first, except in auto mode. To avoid the question, trust the repository's top folder. If that top folder is your home folder, use this instead:

```
--add-dir ~
```

Windows got a separate git change in the same release. When `git` comes from Cygwin or MSYS2, auto mode assumes you have uncommitted work. To let auto mode check, put Git for Windows first on `PATH`.